# Glossary: terms used with Claude structured outputs

**Structured outputs.** A Claude Platform feature under which Claude's response follows a JSON schema. The developer, who supplies that schema with the request, controls the shape of the answer.

**Pydantic model.** A Python class derived from Pydantic's `BaseModel`. In the Anthropic Python SDK such a class can stand as the schema for structured outputs, as in `class Invoice(BaseModel)` with fields like `invoice_number: str`.

**`client.messages.parse()`.** The Python SDK method used for extraction once the Pydantic model is defined. The call takes `model`, `max_tokens`, `output_format` and `messages`:

```python
response = client.messages.parse(
    model="claude-opus-5-6",
    max_tokens=4096,
    output_format=Invoice,
    messages=[
        {"role": "user", "content": f"Extract invoice data from: {invoice_text}"}
    ],
)
```

**`response.parsed_output`.** The attribute of the `parse()` response from which the extracted result is read.

**Strict tool use.** The mode that `strict: true` on a tool switches on.

**Grammar pipeline.** The mechanism that structured outputs and strict tool use have in common; both features run on it.

**Zero data retention (ZDR), qualified.** The eligibility level of structured outputs. It extends to strict tool use as well. Neither your prompts nor Claude's outputs are stored. The qualification has two parts: the JSON schema is cached, and restrictions apply to Covered Models.

**Schema cache.** The only thing kept from such a request is the JSON schema. It stays cached for up to 24 hours, counted from the last time it was used.